When a Claude agent requests several tools in one response, the lead-and-helpers notebook on latency in the Claude Cookbook executes them at the same time rather than one after another. Every call yields its own `tool_result` block, tied to the request by `tool_use_id`. Notes from teammates ride along too: whatever sits in the agent's inbox is added to the end of the final block's content. The Python loop gets its concurrency from `asyncio.gather`.

```python
return {"type": "tool_result", "tool_use_id": block.id, "content": out}
```